The cowork-plugin-customizer skill, part of Anthropic's cowork-plugin-management plugin, includes a note on legacy `commands/` directories, which some plugins contain. According to the skill, the Cowork UI now presents these commands alongside skills as a single "Skills" concept. For that reason it tells Claude to treat `commands/*.md` files the same way as `skills/*/SKILL.md` files when customizing a plugin.